Having no member list sets the default workspace on Claude Platform apart, and as a result organization admins and organization developers can make personal and workspace Developer API keys in it. In general, one of three roles in a workspace (Workspace Admin, which organization admins hold in all workspaces, Workspace Limited Developer, or Workspace Developer) is what permits creating the legacy type of key, the workspace key.